A Python developer who has turned on prompt caching in the Claude API and wants proof of cache hits can find it in the usage data of each response. Tokens that came out of the cache, discounted at a rate that depends on the model, appear in `response.usage.cache_read_input_tokens`. Tokens newly stored in the cache cost roughly 1.25x and appear in `response.usage.cache_creation_input_tokens`. Whatever bypassed the cache is charged at the full rate and shows up in `response.usage.input_tokens`.

```python
usage = response.usage
print("cache hit" if usage.cache_read_input_tokens else "no cache hit")
```